**Q: Isn't MCP just for reading data into Claude? I assumed it couldn't change anything in other systems.**

That assumption is mistaken. Model Context Protocol (MCP) connects Claude to third-party tools, and Anthropic's article on skills and MCP servers (December 19, 2025) says it extends what Claude can access and use. Reading is one recommended use. Under real-time data access, the article lists searching Notion pages, reading Slack messages and querying databases. Acting is another. Under actions in external systems, it lists creating GitHub issues, updating project management tools and sending notifications. An MCP server is therefore the piece Anthropic recommends both when Claude needs current information and when it needs to make something happen in another system.